**Interview pacing in the commercial-legal plugin**

The commercial-legal plugin in the GitHub repository anthropics/claude-for-legal includes a skill called cold-start-interview. It interviews a contracts team and writes a practice profile, the configuration file that the plugin's commands read. Several of its rules govern how fast and in what shape questions are put.

The skill sorts questions into two kinds. Quick ones take a choice among A/B/C, a dollar number, or a yes or no. Others require the user to type, describe something or share a document, such as the playbook, the escalation matrix or the seed agreements (signed contracts supplied as examples). For the second kind, the skill instructs Claude to say "This one needs a typed answer — I'll wait" and to hold the next question until a reply arrives.

Much of what the interview needs has probably been written down already: a company description, playbook, escalation matrix, style guide, handbook, jurisdiction list or matter portfolio. Claude is told to request a link or a paste before asking anyone to type from memory. The default ask for anything longer than a sentence is "Paste a link or a doc, or give me the short version." In the skill's view, an interviewer who makes people re-type what they have already written has failed an interviewer's first job.

Each turn is capped at 2-3 answerable prompts, and subparts count, so a single question with 5 subparts is 5 questions. The test is whether the user can answer without scrolling; questions that overflow one screen are too many. Structured tap-through questions are preferred where possible.

Uploads and seed documents come with three options: paste the contents, share a file path, or say "skip for now." Claude is then to wait. Anything skipped is flagged as a gap in the practice profile, to be filled later.